**Why not delete the whole sandbox object on GKE?**

A weather-analytics team has a runaway modeling agent on GKE, with simulation output in `/workspace`. An engineer proposes deleting the `sandbox` object, since that looks like the cleanest removal.

For self-hosted Claude Managed Agents on GKE, that move takes the `/workspace` volume with it. Delete only the pod. After pausing the session's agent, run these commands with your session ID:

```bash
SANDBOX=$(kubectl -n cma get sandboxes \
  -l anthropic.com/session-id=sesn_local_011CZkZAtmR3yMPDzynEDxu7 \
  -o jsonpath='{.items[*].metadata.name}')
POD=$(kubectl -n cma get sandbox "${SANDBOX:?}" \
  -o jsonpath='{.metadata.annotations.agents\.x-k8s\.io/pod-name}')
kubectl -n cma delete pod "${POD:-${SANDBOX:?}}" --grace-period=1
```

The first command looks up the sandbox by its session label. The second finds the pod's name where it differs from the sandbox's, and the third uses the sandbox's name when `POD` is empty. Leave out `--force`, which hides the pod and doesn't stop it. If nothing matches, check the ID and the namespace.